**Q: Do I swap API credentials per customer when I use Linked billing? I assumed each customer's calls had to go out under their own login.**

You don't have to. In Linked billing, a beta feature of Claude Platform OAuth, your back end sends each Claude API request as your own operator service account. You identify the customer by putting their user profile ID, such as `uprof_01HV9Z`, in the `anthropic-user-profile-id` header. The SDKs set that header from their user profile parameter, which is `user_profile_id` in Python.

The header controls usage attribution: the request counts in that profile's usage whether the customer pays or you do. Payment is a separate choice that you make on each request with the `billing_policy` body field.